A build engineer named Oleg attaches read-only policies for Amazon ECR and AWS CodeArtifact so that Claude Code sessions can look up image and package versions. He figures that read-only access can't outlive the request.

It can. Read-only policies for Amazon ECR, AWS CodeArtifact, and Amazon S3 can include calls that return a token. Such a token works outside the self-hosted Agent Proxy until it expires, for up to 12 hours.

Oleg should omit the token-returning calls from the policy of the proxy's AWS identity unless sessions need them. The proxy also has blocks for dangerous cloud calls, set with `SELF_HOSTED_AGENT_PROXY_BLOCK_DANGEROUS_CLOUD_CALLS`. The `credentials` type of block covers the ECR, CodeArtifact, S3 Access Grants, and S3 Express token calls. Blocks are off by default and best effort, so the trimmed policy remains the limit he relies on.